The Usage and Cost API (legacy, for Claude Console organizations) exposes historical Claude API usage and cost data that serves several operational purposes. Teams use it to monitor product performance, to measure whether a change to their system improved that performance, and to set up alerting. It also supports rate limit optimization: tuning features such as prompt caching, or tuning specific prompts, so that allocated capacity is used efficiently. Analysis through the API can go deeper than what the Claude Console makes available.